Help-desk volunteers at a film festival keep asking for full rights on the scheduling-agent server so that they can fix other people's sessions. The festival's developer is about to grant them through a pattern like `"staff-*"`.

On a self-hosted Claude Managed Agents server with single sign-on, the `admin` role sees and changes everything, and an administrator can also start a session that uses any user's vault. The role therefore belongs only to groups that you trust with every user's MCP tokens.

Map `admin` to exact group names in the `roles` list of the issuer entry, under `auth.issuers` in the settings file:

```yaml
roles:
  - group: cma-admins
    role: admin
```

The highest matching role wins, so anyone in a group covered by `"staff-*"` would have become an administrator. Volunteers without that level of trust can be given `user`.